To make Claude Sonnet 5.5 think harder or less hard about a prompt, you pick a level instead of allotting a number of thinking tokens. The levels are `"low"`, `"medium"`, `"high"`, `"xhigh"` and `"max"`, with `"high"` as the default. The chosen level goes in the `effort` key of the `output_config` parameter. For example, this argument in an Anthropic Python SDK request to `claude-sonnet-5-5` selects `"xhigh"` in place of the default:

```python
output_config={"effort": "xhigh"}
```

Thinking on Claude Sonnet 5.5 is adaptive, meaning that the model decides how much to think per request, and effort steers that decision.